**Anthropic API IP addresses for manual allow lists**

The Anthropic API IP addresses are the published ranges to use when giving the Claude GitHub App access by hand. A GitHub Enterprise Cloud organization that restricts access by IP address can add them to its allow list manually, instead of enabling IP allow list inheritance for installed GitHub Apps. The same list serves for configuring other firewalls. Code Review for Claude Code, on Team and Enterprise plans, depends on this app.